# Binder Gauntlet on one machine or on a cluster: Route A and Route B compared

Anthropic's Binder Gauntlet guide, which covers de novo miniprotein binder design with Claude Code, describes two ways to supply GPU compute. Route A runs the design and prediction tools on the same GPU machine as Claude Code. Route B scales out by submitting GPU steps as batch jobs to a cluster.

| | Route A (first run) | Route B (scale out) |
|---|---|---|
| Compute | One modern data-centre GPU with at least 40 GB of memory, about 8 to 24 CPU cores, 100 GB of disk | A Kubernetes namespace with a GPU node pool where you can create Jobs, Pods and a PersistentVolumeClaim, or a Slurm partition with GPUs |
| Where tools are installed | On the machine | In the container image the jobs use |
| Model weights | Fetched in advance | Baked into the image |
| First run on the public sample target | About an hour of session time | Nearer two hours, because each step waits to schedule |

On Route A, the disk holds model weights and intermediate files, and smaller GPU cards are usable with smaller batches at the cost of a longer run. Route B does not call for cluster-admin rights; `cluster/README.md` lists the exact requirements.

Several rules hold on both routes. Tools are installed before the session starts, each from its own repository, with its licence checked against the organisation's policy. The tools need no network access during the run, so target files and weights are fetched beforehand. The Claude Code session does still send what it reads to the model service.